**Seeing when Cowork users submit prompts**

Each time someone sends a prompt in Cowork, organizations with OpenTelemetry monitoring (Team and Enterprise plans) get a record of it. The record gives the time in ISO 8601 form as `event.timestamp`, an ordering counter as `event.sequence`, the prompt's length as `prompt_length` and its content as `prompt`, next to the standard attributes. The text itself is exported only as the content capture settings allow. To find these records in a collector, filter on the event name `user_prompt`.